**Why does my plugin scan have a `reason` but no `assessment`?**

*My handler for the Claude Plugins API treats any `content_scan.reason` as the problem found in the files and reports it to the plugin author. Today it broke on a missing `assessment`.*

Your handler probably hit a scan whose `status` is `errored`. In that state the `content_scan` object has no `assessment`, and `reason` explains why the scan ended in an error, with values such as `scan_did_not_finish`. It is not a concern that the scan found in the plugin. Read `status` first and branch on it. When the scan is `completed` with `fail`, `reason` gives the main concern. When it is `errored`, `reason` tells you what went wrong with the scan itself.